**Q: I'm syncing our plugin marketplace from GitLab to claude.ai and got a dialog called "Finish webhook setup in GitLab". Did something break?**

Nothing broke. That dialog appears when the GitLab access token used by organization sync, the claude.ai feature that distributes an organization's plugins from a Git repository, can't create the webhook that automatic sync relies on. Claude hands you a webhook URL and a token, and you add both yourself in the GitLab project under **Settings > Webhooks**.

Copy the token into GitLab before you close the dialog, because Claude shows it only once. Automatic sync starts after the webhook is in place in GitLab. The GitLab configuration that holds your access token is in public beta and applies only to plugin marketplace sync.